Only an app managed from the Enterprise Admin Console is signed in as a user when the built-in browser of Claude Desktop on third-party (3P) checks a public website address against Anthropic's site safety list. For any organization that doesn't use the console, the logs Anthropic retains for this site safety check therefore have an empty account ID.